When LP statements have already been generated but have not yet gone out, they can be audited before distribution. A plugin for that step appears in the Claude marketplace on claude.com, where it can be added to Claude. It works on pre-generated statements, checking them ahead of their release, and it is called Statement Auditor.